**Q: I keep seeing `deferred` on tool spans from Claude for Outlook and Excel. Does it mean someone postponed the approval?**

No. In the telemetry that Claude for M365 sends to a custom OpenTelemetry collector, `deferred` is a value of `tool.accept_decision` on the `agent.tool_execution` span. It means the add-in required no approval when the tool started, and the tool is one of six that the add-in does not hold for approval before they start:

- `execute_office_js`, which runs a script Claude wrote
- `store_blob`
- Outlook's `present_draft_email`, `present_draft_event`, `set_appointment_recurrence`, and `update_writing_style`

Some can ask later. `execute_office_js` asks only if its script reaches a step that needs approval, while `set_appointment_recurrence` and `update_writing_style` ask before they write. The other three never ask.